Starting work in the tools where teams already collaborate, so that not every step requires someone to open a code editor, is the key to a multiplayer environment in the view of Carvana's SVP of Engineering and Analytics, Alex Devkar. He pictured product managers and engineers going together from an identified bug or a proposed idea to a developed and shipped solution. His remarks, in Anthropic's case study of the online car retailer, concerned flows built on Claude Tag, an AI agent in Slack.